**Model support for the user profile ID on Amazon Bedrock**

The user profile ID, which attributes a Claude request to an end customer, is accepted by every model on Amazon Bedrock but one. The exception is Claude Opus 4.1. When a request for Claude Opus 4.1 includes the ID, it can fail with a `400`, so send those requests without it. They won't be attributed to an end customer as a result.